# How to recover when Claude Code cannot get a web page or search result

Claude Code can fetch a page with its WebFetch tool and can also run a web search. Each kind of failure has its own recovery step.

## 1. The site goes quiet

The message is `No data for <n>s. The site or this network isn't answering.`, where `<n>` is a number of seconds. If the site is slow, give it more time by setting the environment variable `CLAUDE_CODE_WEBFETCH_SILENCE_MS` to a longer time. The unit is milliseconds, so a value of two minutes looks like this:

```bash
export CLAUDE_CODE_WEBFETCH_SILENCE_MS=120000
```

The figure above is only an example. Choose a time longer than the wait that the message reported.

## 2. WebFetch shows a short summary of the failure

These messages come from WebFetch:

- `The site refused Claude's visit`
- `The site's rules don't let Claude read this page`
- `The site says this page doesn't exist`
- `The site may be down, or Claude can't read this page's format`
- `Too many requests right now`
- `Something went wrong on our side, not on the site's`

For any of them, press `Ctrl+O` in the terminal. Claude Code then displays the full result that Claude received.

## 3. A search names unreachable domains

During a web search, the API can return `The following domains are not accessible to our user agent`. The message lists the sites concerned. Ask Claude to search again without those sites, for example: "Repeat that search and leave out the domains named in the error."